**Getting "SharedArrayBuffer is not defined" in my Zoom web app. What's wrong?**

According to the Zoom plugin's SharedArrayBuffer guide (anthropics/knowledge-work-plugins repository), that error has two possible causes: the headers aren't configured, or the browser doesn't support cross-origin isolation. The headers in question are `Cross-Origin-Opener-Policy` and `Cross-Origin-Embedder-Policy`, which the Zoom Meeting SDK Web page needs before the SharedArrayBuffer shared-memory API becomes available.

The guide gives three steps. First, open the Network tab in DevTools and verify that the headers are being sent. Second, make sure they are on ALL responses, not just the HTML. Third, check whether a CDN or proxy is sending conflicting headers.